**Q: How long should a newsletter be under the internal-comms skill, and where does it get sent?**

The company newsletter guide in the internal-comms skill of Anthropic's anthropics/skills repository sets a loose target. It says the update "should be maybe ~20-25 bullet points long," so the range is approximate and is not a hard limit. On delivery, the guide says the newsletter will be sent via Slack and email, and it tells Claude to make the update consumable for those channels. In practice, the guide is asking for about 20 to 25 bullets summarizing the company's past week or month, written so that employees can easily take them in as a Slack message or an email.